The listing-video skill is included in Just Listed, a plugin for Claude. It takes photos and video clips and makes a real estate listing video in MP4 format. Within that video, the skill adds smooth Ken Burns camera moves, transitions, music and a title. The voiceover can come from one of two inputs supplied by the user: their own recording or a pasted script.